**Q: System-style content belongs up top, so I inserted my restated rules just below the summary. Review flagged it. Why?**

A `role: "system"` message between the `compaction` block and the kept turns breaks the thinking in those turns. For the Claude API's on-demand compaction (beta `compact-2026-09-04`), the first request that uses the block has a fixed order, shown in Python:

```python
messages = [block_message, *kept_turns, new_user_turn, redeclare_message]
```

`block_message` is the `assistant` message holding the block. `redeclare_message` is the `role: "system"` message restating the text instructions and tool changes that sat inside the summarized messages. Skip tool changes if the block carries `tool_changes`. Leave that system message in the same place on all later requests.